**Does losing the prompt cache reset code execution?**

*I changed `tool_choice` halfway through a data-analysis session, which invalidated my messages cache. Does that carry over to the state in Claude's code execution container?*

The two aren't linked. On the Claude API, the code execution tool's container state is independent of the prompt cache. A cache invalidation is not a change to the container, and a cache hit or miss tells you nothing about what the container holds. Reason about each one separately.

Code execution does meet caching elsewhere. It's a server tool, so when your request has at least one `cache_control` marker, the API automatically places a breakpoint on its result before the next iteration of the agentic loop. That breakpoint always uses the default 5-minute TTL and concerns the prompt prefix.